Aiko changes into her mobile app's folder before checking on Claude's background work, expecting to see only that app's tasks. Jobs from her blog and her infrastructure repository show up too.

This is the default in Claude Code's agent view (research preview): it lists every background session she has started across all her projects, whichever directory she opened it from. To limit the list to one project, she passes `--cwd`:

```bash
claude agents --cwd ~/projects/my-app
```

Now only sessions started under that directory appear. A session that has since moved into a worktree under `~/projects/my-app/.claude/worktrees/` stays in the filtered list, so Aiko doesn't lose sight of it.